**Go, Claude Managed Agents: how do I build a set of event IDs a session has already emitted?**

Iterate the auto-paginating event list and store each ID as a key in a map with empty-struct values:

```go
seenEventIDs := map[string]struct{}{}
history := client.Beta.Sessions.Events.ListAutoPaging(ctx, session.ID, anthropic.BetaSessionEventListParams{})
for history.Next() {
    seenEventIDs[history.Current().ID] = struct{}{}
}
if err := history.Err(); err != nil {
    panic(err)
}
```

`history.Next()` advances through the session's past events, and `history.Current().ID` gives the identifier of each one. Check `history.Err()` once the loop finishes. This set is the deduplication step of a mid-session reconnect in the Anthropic Go SDK: build it while the stream from `StreamEvents` is already open and buffering, then consult it as you tail live events.